**`oid` and `sub` as gateway user keys for Claude Desktop**

`oid` and `sub` are the token claims that hold an identity provider's immutable user ID. In Claude Desktop single sign-on to an LLM gateway, key each gateway user record on one of them instead of on email:

* **Microsoft Entra ID**: `oid`
* **Okta and most other OIDC providers**: `sub`

A record keyed this way survives when the person's email address or name changes. In LiteLLM, the chosen claim goes in `user_id_jwt_field`.